**We're weighing whether to write our own agent infrastructure. What happened when Pendo tried that before it moved to Claude Managed Agents?**

Pendo spent about three months on different homegrown solutions, and they did not work for the company, according to its Chief AI Officer, Zain Lakhani. Without Claude Managed Agents, Anthropic's APIs for cloud-hosted agents, Pendo was responsible for all the infrastructure around the agent itself. Session management was his main example. Sessions were stored on disc, and for every interaction Pendo had to locate them, retrieve them, upload them and re-download them. The shared memory layer required the same kind of manual work. This was during the effort to build Novus, Pendo's product for detecting and fixing usability issues.